# Reference card: four repository codes, by what you sent

This card covers the beta Claude Tag API for Claude Enterprise organizations. A Bundle grants repository access through two lists: `repositories` for write access and `read_only_repositories` for read-only access. All four codes below have status `400` and concern *added* entries, meaning entries absent from the same list in a current read.

**You sent only `repositories`, and an added entry covers a read-only repository.**
Code: `repository_read_only`. Send both lists to grant write access.

**You sent only `read_only_repositories`, and an added entry names a repository with write access.**
Code: `repository_writable`. Send both lists to make it read-only.

For either code, you may prefer to leave access as it stands. In that case, remove the entries named in `error.details.repositories` from the list that you sent.

**You used a repository's old name.**
Code: `repository_renamed`. Take the replacement from `error.details.current_names` and resend the list.

**You went over a limit.**
Code: `repository_limit_exceeded`. A list that gains an entry can't exceed 1000 entries. Separate caps restrict the number of GitHub accounts that a Bundle has access in and the number of repositories within one account. Send a list that fits. An entry of the form `owner/*` in `repositories` grants an entire GitHub organization.

**Field names in the SDKs**

| API field | Java, PHP | C#, Go |
|---|---|---|
| `repositories` | `repositories` | `Repositories` |
| `read_only_repositories` | `readOnlyRepositories` | `ReadOnlyRepositories` |